Brand fonts and colors reach a Claude Slides deck through whichever default applies to you. A personal default takes priority. Without one, your organization's default is applied, except when you've switched it off for yourself. When neither default exists, Claude asks you to pick. All of this depends on having a design system set up in Claude.